The JSON envelope of a Claude Managed Agents (beta) webhook is the same for every event: a top-level `type`, `id` and `created_at`, plus a `data` object. `created_at` says when the event occurred. Java and PHP name it `createdAt`, while C# and Go name it `CreatedAt`. Don't substitute the `webhook-timestamp` header for it, since that header times the delivery attempt.

```json
{
  "type": "event",
  "id": "whe_9d5c1f7e...",
  "created_at": "2026-03-18T14:05:22Z",
  "data": {
    "type": "session.status_idled",
    "id": "sesn_01XYZ...",
    "organization_id": "8a3d2f1e-...",
    "workspace_id": "c7b0e4d9-..."
  }
}
```